**Connector URL, authentication settings, client ID**

The connector URL, the authentication settings to choose, and the OAuth client ID (if there is one) make up the information an Owner needs to add a connector for a Claude Enterprise MCP tunnel. The engineer who deployed the tunnel stack supplies these items for each MCP server. The Owner, meaning someone with the Owner or Primary Owner role, carries out the steps in claude.ai, so the deploying engineer is not the one who creates the connector.